NARRATIVE is the panel in the full hill-climb report viewer that displays the contents of `narrative.md`, the status table and running summary for a `/claude-api hillclimb` run on a Claude-powered app. If the full viewer is not available, the same information is read by opening `narrative.md` directly. In both cases the value depends on the file being kept current, which lets the user, or a session that resumes the run, see the state of play in one screen at any point.